**The key for Connectors API writes**

An Enterprise Admin API key with the write scope for connector requests performs four actions in the Connectors API: approving a request, denying a request, setting a block and removing a block. A block bars a connector from member requests. A Compliance Access Key can perform none of the four. The Connectors API is part of the Admin API, is in beta for Claude Enterprise, and isn't available to organizations with HIPAA readiness enabled.